**I've never sold anything online, and I assumed Subbly was really meant for big established brands. Is that right? Also, can I try it before paying?**

That assumption is only half the picture. According to Subbly's listing in the Claude marketplace, the platform is used by first-time entrepreneurs as well as by established brands that are scaling, so someone opening a first store is among the users it names. The listing also says Subbly provides everything you need to get started building an ecommerce website using AI and to grow the business afterward; those are Subbly's words about itself. On your second question, the listing states that a free trial is available for new users.